Limiting a dashboard to a span of dates starts, in Anthropic's build-dashboard skill (data plugin, anthropics/knowledge-work-plugins), with two date inputs that refilter the dashboard whenever they change:

```html
<input type="date" id="filter-date-start" onchange="dashboard.applyFilters()">
<span>to</span>
<input type="date" id="filter-date-end" onchange="dashboard.applyFilters()">
```

Rows dated before the start or after the end are dropped, compared after conversion with `new Date()`. The comparisons are strict, so rows matching a boundary value are kept, and a bound left empty places no limit. The skill's helper with this logic is `filterByDateRange(data, dateField, startDate, endDate)`.